The entry bundle endpoint of the Compliance API, `GET /v1/compliance/transparency_log/tile/entries/{index}`, returns event plaintext from the Access Transparency transparency log (beta). A bundle is a group of consecutive log entries, and it contains the canonical bytes of each Access Transparency event, not only a hash of them. The access rule for the whole log follows from this content. All transparency log endpoints, including those for proofs and hash tiles, require the scope that you use for the Activity Feed.